**Q: What kind of work does the Defender Advantage Fund pay for?**

Anthropic's Defender Advantage Fund (0xDAF), launched on August 21, 2026 with $35 million in Claude credits for organizations helping open-source maintainers secure their software, focuses its grants on three areas. One is patching live vulnerabilities in widely used open-source projects. Another is automating scanning and patching in ways that other projects can replicate. The third is helping projects pursue more ambitious security approaches that make them resistant to whole classes of attack.